Marta runs a small analytics team, and she built a Model Context Protocol (MCP) server with a tool that regenerates a quarterly report. The tool needs several minutes, and all that time the calling client waits on one open request. When her laptop loses its connection, the finished report has nowhere to go.

The MCP Tasks extension is designed for this problem. It adds asynchronous execution for long-running MCP operations. Rather than blocking until the report is ready, Marta's server answers with a durable task handle. The client uses that handle for three things: polling to see how the work is progressing, supplying input if the server needs any partway through, and retrieving the final result even after it has disconnected and reconnected. Polling is done by calling `tasks/get` with the handle's `taskId`.